Server-to-Server OAuth apps lack Zoom's Chatbot/Team Chat feature, so the `build-zoom-team-chat-app` skill, from the partner-built Zoom plugin in Anthropic's knowledge-work-plugins repository, says not to use them for a Team Chat integration. Chatbots are supported by a single app type, according to the skill. To create it, go to the Zoom App Marketplace at marketplace.zoom.us, click Develop, then Build App, and select General App (OAuth).